Each morning Diego runs `git status --short`, copies the result and pastes it into Claude Code above the same request to plan his cleanup. He wants the current state of the repository included automatically.

Dynamic context injection in a Claude Code skill does this. Inside `SKILL.md`, a placeholder written as `` !`<command>` `` runs the shell command before the skill content goes to Claude. The output takes the placeholder's spot, so Claude reads real data and never the command itself.

```yaml
---
name: cleanup-plan
description: Plan cleanup of uncommitted changes
allowed-tools: Bash(git status *)
---

Current changes: !`git status --short`

Suggest how to group these changes.
```

Typing `/cleanup-plan` delivers the live file list. Injected commands never prompt for permission. Outside auto mode, a command whose permission check doesn't return allow aborts the invocation, which is why `allowed-tools` pre-approves this one.